One viewing is all you get of the complete value of a newly created admin key in claude.ai, and it doesn't appear in full a second time. Move it into a secrets manager before leaving the page. You can recognize the value by its `sk-ant-api01-` prefix: it is the secret of an Enterprise Admin API key, which programs use to call the APIs that manage a Claude Enterprise organization.